**My `for await` loop over a Managed Agents event stream finished without throwing. That means the agent is done, right?**

Not necessarily. A stream from `client.beta.sessions.events.stream(session.id)` (TypeScript SDK, `beta` namespace) can fail, and it can also end with no error at all while the turn is still in progress. A clean exit from the loop therefore proves nothing about the agent's state.

What tells you the turn is over is a status event: `session.status_idle` with a `stop_reason.type` other than `"requires_action"`, or `session.status_terminated`. Record whether you actually read one of those. If the stream throws or closes before you have, reconnect to the Claude Managed Agents session, and keep reconnecting until that status arrives.